**How Claude Desktop learns the address of a newly created machine**

After running your provisioning tool, Claude Desktop reads the tool's standard output to find the host, so progress messages and anything else must stay out of that stream. The host arrives either as a single JSON object or as a single line in `host` or `user@host` form, the same form that the `ssh_host` parameter takes in a `claude://code/new` SSH link. The exit code has to be 0. These are the requirements for the program set in the `command` field of an `sshHostCommands` entry.

```json
{"sshHost": "dev@devbox-1234.example.com", "sshPort": 2222}
```